# Two routes to Zoom's token endpoint: User OAuth and Device Flow compared

Zoom has two three-legged OAuth flows, meaning flows in which a user authorizes the app. As laid out in the OAuth flows guide of the partner-built Zoom plugin in Anthropic's knowledge-work-plugins repository, both collect their tokens from `/oauth/token`, but they send different things there.

| | User Authorization OAuth | Device Authorization Flow |
|---|---|---|
| `grant_type` | `authorization_code` | `urn:ietf:params:oauth:grant-type:device_code` |
| Other fields sent | `code`, `redirect_uri` | `device_code` |
| Origin of the code | The redirect after the user clicks "Allow" | `POST /oauth/devicecode` with `client_id` |
| Call pattern | An exchange in the callback | Polling every `interval` seconds until success or timeout |

For User OAuth, the app posts a form-encoded body to `https://zoom.us/oauth/token` with the header `Content-Type: application/x-www-form-urlencoded`. It identifies itself with `Authorization: Basic` followed by the base64 encoding of `CLIENT_ID:CLIENT_SECRET`.

A device needs an earlier call before it can poll. The response to its `/oauth/devicecode` request contains `device_code`, `user_code`, `verification_uri` and `interval`, and two of those values, `device_code` and `interval`, drive the polling. The credentials this flow requires are a Client ID and a Client Secret.

On lifetimes, the guide gives a Device Flow access token 1 hour. It says the refresh token's lifetime varies, with about 90 days common for some user-based flows, and advises treating that as changeable behavior. User OAuth tokens can likewise be refreshed for as long as the refresh token stays valid, a period that varies and is commonly about 90 days. In that flow users authorize access to their own accounts, and every user receives a separate access token and refresh token.